**`artifactsClaudeEnabled`, `artifactsConnectorsEnabled`, `artifactsDeviceAccessEnabled` and `artifactsEmbeddedVideosEnabled`**

These four managed-configuration keys set what artifacts may use in Claude Desktop on 3P, the third-party deployment of the desktop app. `artifactsClaudeEnabled` is labeled "Allow Claude in artifacts", and `artifactsConnectorsEnabled` is labeled "Allow artifact connectors". `artifactsDeviceAccessEnabled` is labeled "Allow artifacts to use devices", and `artifactsEmbeddedVideosEnabled` is labeled "Allow embedded videos in artifacts". Their category is Capabilities, and each carries the Admin Console badge that marks support for that kind of deployment.